The address `https://gitlab.com/owner/repo/-/issues/123` is where a click on an issue mention leads when Claude Code finds that your repository's git remote is hosted on gitlab.com. It differs from the GitHub pattern, `https://<host>/owner/repo/issues/123`, by the extra `-` path segment. Claude Code produces it as an issue reference link when Claude writes `owner/repo#123` and the terminal can show hyperlinks.